**Credentials after `ant auth login`**

`ant auth login` signs you in through `ant`, Anthropic's CLI for the Claude API, and the result is used by more than the CLI. Both the Anthropic SDK and the CLI pick up your signed-in credentials automatically afterward.

```bash
ant auth login
```

There is one exception. The automatic use of those credentials applies unless the `ANTHROPIC_API_KEY` environment variable is set.